**The web fetch tool and later web features in Claude Code**

The web fetch tool was added in Claude Code 0.2.53 on April 2, 2025, and let Claude view URLs that the user pasted in. Version 0.2.70 (April 17, 2025) made network commands like curl available for Claude to use and let it run multiple web queries in parallel. Version 0.2.105 (May 8, 2025) then let Claude search the web.